Video Game Studio is a plugin listed in the Claude marketplace on claude.com. Its listing describes a short path from concept to play: a person tells Claude an idea for a game, and minutes later that person can play it. According to the listing, the result is a finished game that runs in a browser and comes with levels, sound and a real ending.